**How does a brand-new claude.ai project end up device-protected? The person who made it says they only created a private project.**

That can be enough. When **Require trusted devices** is on, a private project that someone creates on a trusted device can start out protected, meaning that people can use it only on a device they registered as trusted. Protection applies to projects in the new projects experience.

Find the setting in claude.ai under Organization settings, on the Capabilities page, under **Remote sessions**. Turning it off later doesn't undo the protection: the project stays protected.

For the beta project tag endpoints, requests for a protected project's tags return the same `404` error as for a deleted project, although the project keeps its tags.